**Q: Sonnet 5.6 is half the price of Opus 5.6. I assume that means a smaller window or older knowledge?**

Neither. Claude Sonnet 5.6 costs $2 for input and $10 for output per million tokens (MTok), against $4 and $20 for Claude Opus 5.6, yet these specifications are the same on both:

- a 1M-token context window
- 128K max output on the synchronous Messages API
- adaptive thinking that is always on, with the model deciding how much to think, steered by effort
- a default effort of `medium` on the Claude API
- a reliable knowledge cutoff of Oct 2026, the date through which knowledge is most extensive and reliable

Context size, output limit and cutoff therefore give no reason to prefer one over the other.